`user.interrupt` is a client event in Claude Managed Agents (beta). With dynamic workflow runs open, an interrupt that has no `session_thread_id`, or that names the primary thread, stops the agent's turn and ends no run. An interrupt that names one of a run's threads stops nothing. More generally, no event that the client sends ends a workflow run.